**Why a user's Claude Code settings cannot undo some Desktop configuration**

When a user of Claude Desktop on 3P (third-party) edits their own Claude Code settings, certain organization settings still hold in each Code session. A separately deployed `managed-settings.json` generally cannot replace them either. The cause is the delivery method: the app sets them as environment variables or launch options on the Claude Code process itself. Keys handled this way are known as always-applied keys. The protection has per-key exceptions, such as `autoModeClassifierModel`, where Claude Code managed settings that set `CLAUDE_CODE_AUTO_MODE_MODEL` can take priority.